Both-directions coverage pairs eval cases in which a behavior should happen with cases in which it should not. Claude Platform's eval health checklist illustrates it with search: a suite that tests "does the agent search when it should" also needs "does the agent not search when it shouldn't." When the second group is missing, an agent that searches on every input receives a perfect score, although it never decides whether a search is warranted.